**Questions and answers: sending a user profile ID from different Claude clients**

A user profile represents one end customer on Claude Platform. Its `uprof_` ID travels in the `anthropic-user-profile-id` header, which the Python SDK adds when you set `user_profile_id`:

```python
client = anthropic.Anthropic()

message = client.messages.create(
    model="claude-opus-5-6",
    max_tokens=1024,
    messages=[{"role": "user", "content": "Hello, Claude"}],
    user_profile_id=profile_id,
)
```

*One of my services sends the ID and another omits it. Does that matter within a conversation?*
It does when the profile's `access_type` is `passthrough`, the type for a company buying API access from you. Moving between that ID and no ID, or another ID, lets the API discard earlier thinking blocks as if they came from another account. `claude-opus-5-6` in the example would then respond without that earlier reasoning.

*Token counting generates no answer. Why include the ID there?*
A count made without the conversation's `passthrough` ID can leave out those thinking blocks.

*How do I set the ID from Claude Code or the Claude Agent SDK?*
Configure `anthropic-user-profile-id` as a custom header and authenticate with a credential from the organization that created the profile, not a claude.ai login. On Amazon Bedrock, contact your account team instead.

*Can one Agent SDK process alternate between customers?*
No. The custom header holds for the whole process, so each end customer needs a separate one.

*What happens if I mistype the ID?*
A malformed ID draws a `400` with type `invalid_request_error`. The check runs on every request to the Claude API, Claude Platform on AWS, Claude Models on Google Cloud (Anthropic managed), and Microsoft Foundry deployments hosted on Anthropic.